**Q: We run a lot of timed cloud jobs in Claude Code. Is there a cap on how many can kick off in an hour, and do the extras get dropped?**

Scheduled runs are limited to 100 per hour, counted for your account. One-off runs, which are scheduled once for a specific future time, count toward the same 100. A run over the limit isn't dropped; it waits until the limit resets.

This hourly limit is separate from your subscription usage and has no overage, so usage credits won't raise it. Cloud scheduled tasks in Claude Code are in research preview, and their limits may change.